Felix wants Claude Code to hop into a separate copy of his repository mid-conversation again. He has learned that a setting took this ability away, but he can't tell which of his configuration files is responsible.

The tools he lost are `EnterWorktree` and `ExitWorktree`, which move Claude into and out of git worktrees. Claude Code removes or refuses them while `permissions.blockWritesOutsideWorkingDirectories` is on. Restoring them takes three steps:

1. Run `/status` in the session to list the setting sources it loaded.
2. Delete the `permissions.blockWritesOutsideWorkingDirectories` key from every file that sets it.
3. Restart Claude Code.

One case calls for someone else. If the key comes from managed settings, Felix should ask his administrator whether the policy should change.